Claude Managed Agents is one of three implementation paths in Claude for commerce, the open-source blueprint for shopping and merchant agents, and it runs on the Claude API. The other two paths, built on the Messages API and the Claude Agent SDK, have a wider reach. Besides the Claude API, they run against Amazon Bedrock, Claude Models on Google Cloud (Google managed), Microsoft Foundry, or your own gateway.